# One tool entry, three ways to deliver the beta value

A team keeps a desktop automation agent on `computer_20251124`, a beta version of Claude's computer use tool. Its `tools` entry looks like this:

```json
{
  "type": "computer_20251124",
  "name": "computer",
  "display_width_px": 1024,
  "display_height_px": 768,
  "display_number": 1
}
```

Every request with this entry needs the value `computer-use-2025-11-24`. The older `computer_20250124` version takes `computer-use-2025-01-24` instead. Where the value goes depends on the route.

**Route 1: raw HTTP to the Claude API.** Send it as a header:

```
anthropic-beta: computer-use-2025-11-24
```

**Route 2: a Go service using the SDK.** Put the value in `Betas` and call through the beta namespace. C# uses the same name, Java calls `.addBeta()`, Rust calls `.add_beta()`, and the general name is `betas`. The beta Messages API reference covers the parameters.

**Route 3: Amazon Bedrock's InvokeModel API (`bedrock-runtime`).** No header carries the value here. It goes into the request body, shown as a fragment:

```json
{ "anthropic_beta": ["computer-use-2025-11-24"] }
```

On each route the beta value exists for the computer use tool alone; bash and text editor tools in the same request do not require it.

The route also affects model choice. `computer_20251124` is listed for Claude Sonnet 4.6 and 5, Claude Opus 4.5, 4.6, 4.7, 4.8 and 5, Claude Mythos 5 and 5.1, and Claude Fable 5 and 5.1. On Amazon Bedrock, Claude Haiku 5.5, Claude Sonnet 5.5, Claude Opus 5.5, Claude Mythos 5.2 and Claude Fable 5.2 accept it too. Claude Opus 5.5 shows the difference: Bedrock takes this version, whereas the Claude API returns a 400 error and accepts only `computer_toolset_20260801`.